The Zoom Video SDK UI Toolkit, a pre-built video UI library for the web, is recommended in four situations by the `ui-toolkit/web` skill of the partner-built Zoom plugin for Claude. The first is wanting a complete video solution quickly. The second is needing Zoom-like UI consistency. The third is not wanting to build custom video UI, and the fourth is needing standard features, for which the skill names chat, share and participants.